**Why Code sessions still remember after the notes are switched off**

A backend engineer hears that her company has stopped Claude from remembering things between sessions, yet her coding sessions still seem to recall details about her work. She suspects that the setting failed.

The setting can be working as designed. Her company runs Claude Desktop on third-party (3P), and the administrator put `mcp__memory` in the `disabledBuiltinTools` configuration key. In Claude Desktop 19.9903.0 or later, that entry stops Claude from reading or saving memory notes, its Markdown files of user preferences and corrections, in tasks, chats, and scheduled tasks. This holds both inside a project and outside one.

Code sessions are the exception. The `mcp__memory` entry doesn't cover the memory that Claude Code keeps in Code sessions, so it doesn't reach what she notices there.